**Ordinary assistant messages from other vendors' models**

An ordinary assistant message, for preserved thinking on the Claude API, holds `text` and `tool_use` content and no `thinking` blocks. That is the form in which a non-Claude model's turn can enter a conversation harmlessly. Two further conditions apply: the message goes after the existing history, and nothing earlier is changed. Under those terms Claude's previous `thinking` blocks remain valid, and so does thinking that Claude Fable 5.1 produces after the non-Claude turn.